**Q: I kicked off my first eval run from the Claude Academy course and nothing has printed for 20 seconds or so. I picked Haiku, so I assumed it would be instant. Is it stuck?**

A wait of that length is within what to expect. The simple Python eval pipeline in the course "Building with the Claude API" takes some time to get through a full dataset, and even with Claude Haiku it can take around 30 seconds. The `run_eval` function goes through the test cases in a plain `for` loop, sends each one to Claude, and returns the list of results only after the last case is done. This basic version has no performance optimizations yet, which the course treats as a later refinement.